A draft runbook at a courier company reads: step one, cancel the old credential; step two, install its replacement. The author assumed that the connection between Claude and the parcel-tracking server accepts only one credential at a time, and scheduled the swap for a Sunday night.

That assumption doesn't hold for an MCP tunnel in Claude Enterprise. A tunnel can hold more than one connect token and more than one certificate authority (CA), so old and new can overlap. The runbook's two steps should trade places:

1. Deploy the new connect token or CA.
2. Have an Owner (Owner or Primary Owner) revoke the old one.

For the second step, the Owner opens the tunnel's page from **Organization settings > Tunnels** in claude.ai and picks **Revoke** from the three-dot menu of the old token or CA.